"Surely 200,000 tokens covers a handful of documents," a lab's software lead argued when planning a research agent on the Claude API. He wanted to skip context management until usage grew.

One measured run shows how fast that room can disappear. In the Claude Cookbook guide published March 20, 2026, a baseline research agent ran with no context management on a 1M-token window, and its token trajectory was then clipped at the turn where context first exceeded 200K. Seen from a 200K-token window, the agent completed only 3 turns before the point where the API would reject the next request. Its last successful context was 168,242 tokens, with 8 file reads attempted and 2 notes taken.

For a file-heavy agent like his, compaction, tool-result clearing or memory belongs in the first version. All three have first-party support in the Claude API.